**Which object tracks a CMA session in the cluster?**

With a warm pool, `cma-dispatcher` tracks a CMA session through a SandboxClaim that names `spec.warmPoolRef`; that is the claim path, available only on Kubernetes Agent Sandbox `v1beta1`. Without a warm pool, the Sandbox plays that role itself, holding the `anthropic.com/session-id` and handoff annotations that would otherwise sit on a claim. The dispatcher builds it from the template in the running state, sets `shutdownPolicy: Retain`, and has its fetch container read a new nonce Secret owned by that Sandbox. This second arrangement is the direct path.